Jobs for a wholesale bakery's ordering agent began failing right after a small container change. The developer had attached a read-only disk volume exactly where the agent's supplier price notes appear, hoping to make them tamper-proof.

The volume is the cause. In a Claude Managed Agents self-hosted sandbox (beta), the notes are a memory store, and the worker, the process that claims work items and runs their sessions, creates each store's `mount_path` directory under `/mnt/memory/` itself. A mount puts a directory at that path, and the worker fails the work item if anything already exists there.

Remove the volume and attach the store with `access: "read_only"`, so that `write` and `edit` refuse changes and nothing is uploaded. To keep the local files unchanged as well, disable `bash` for the agent and give it no custom tools or MCP servers that write to the sandbox's filesystem.